It can be tempting to trim a Claude Opus 5.6 response down to its tool call before returning the tool's output. On the Messages API, don't. The assistant message that comes before the next `tool_result` should be the complete response, including its thinking blocks, and this holds on every pass through the loop. Blocks that show up between tool calls come from interleaved thinking, the feature that lets the model reason after each result.